**Q: So if Flexpa puts all my labs and medications in front of Claude, I figure I can use it to decide on a treatment or get medical advice, can't I?**

No. Flexpa's listing in the Claude marketplace sets a clear limit on the connector: "It is not a clinical decision-making tool and does not provide medical advice."

The stated purpose of the Flexpa connector for Claude is reviewing your own records. You can use it to look up which medications are in your record, see a lab result with its reference range, or search your clinical notes. Choosing a treatment is a clinical decision, and Flexpa says the connector is not a tool for that. The wording also specifies your own records, so the connector is described as a way to review your personal health data.